Claude Code managed settings can apply to a whole organization or group by group, with a group order, settings for each group, and defaults for everyone else. Controlling that arrangement through an API is the job of the beta Claude Code Managed Settings API. Its two Enterprise Admin API key scopes are `read:claude_code_managed_settings` and `write:claude_code_managed_settings`. A key created in one organization can't use them on another, because they act solely where the key was made.